A fresh UUID added to the system prompt on each call is enough to keep Claude API prompt caching from ever hitting. The same goes for a `datetime.now()` timestamp there, for `json.dumps()` output whose keys are not sorted, and for tools that differ from one request to the next. The symptom is `response.usage.cache_read_input_tokens` staying at zero over repeated requests meant to share a prefix. Each of these causes is known as a silent invalidator.